**Parsing a list of External Storage**

Code that handles a listing of External Storage from the Claude API needs to read two things: the records on the current page, and a cursor indicating whether more records follow. The response is an object that wraps both, not a bare array. For the beta endpoint `GET /v1/organizations/external_storage` (List External Storage), the records are `BetaExternalStorage` objects inside the `data` array, and the cursor is `next_page`, typed as string or null.